Up to one message a day when a scheduled task signs in to a website, and roughly one a month per device that uses a stored login: those are the recurring emails to expect once Claude signs in to sites for you. Anthropic also writes when a login is removed, when one is switched to "Always allow," when a passkey is set up, and when "Start over" is chosen after a lost passkey. These notifications are part of Claude's saved logins, a beta gradually reaching Pro, Max, and Ultra plans in the US.